**Q: In my Python MCP server I return a string like "Error: booking failed" when something goes wrong. That counts as reporting an error, doesn't it?**

It doesn't. In the MCP Python SDK, a message returned as a plain string comes back as a successful result, whatever the words say. To mark the result as failed, raise `ToolError`:

```python
from mcp.server.mcpserver.exceptions import ToolError

# inside a book_room tool, after the call to the booking API
if response.status_code == 404:
    raise ToolError(
        f"No room has the ID {room_id}. "
        "Call find_available_rooms to look up the room's ID."
    )
```

Any tool that changes data, such as one that books a meeting room, should raise this real error for its failures. The text you pass to `ToolError` is the error message, so use it to tell Claude what to do next.